**Q: I'm new to sales and I write a lot of cold messages. Can the Common Room plugin for Claude help with wording, and is it only for email?**

It can help, and it goes beyond email. The Compose Outreach feature of the Common Room plugin, as described in its Claude marketplace listing, drafts three kinds of content: emails, call scripts, and LinkedIn messages. The listing says those drafts are grounded in the contact's real activity and signals. Signals here means the product usage, engagement, and intent data that the listing says the plugin works from. If you plan to phone someone, the call script is the format to ask for.